A support operations lead wants to connect his call center's staffing data to a dashboard, and he assumes that Zoom's API documentation in his team's tooling only covers meetings and webinars.

The `build-zoom-rest-api-app` skill in the Zoom plugin for Claude (anthropics/knowledge-work-plugins) has a group called Additional API Domains that goes much further. Its reference files include Events, Scheduler, Tasks, Whiteboard, video management, Video SDK REST APIs, Marketplace app management, commerce and billing, Contact Center, quality management, workforce management, healthcare, auto dialer, number management, Revenue Accelerator, Virtual Agent, Cobrowse SDK, Cloud Room Connector and Clips.

For his dashboard, the relevant files are `references/contact-center.md`, `references/workforce-management.md` and `references/quality-management.md`. One file name can mislead: `references/crc.md` documents Cloud Room Connector APIs, while CRC validation for webhooks appears in the skill's `examples/webhook-server.md`.